Between small edits and hard debugging, a graduate student keeps changing how Claude Code balances speed against intelligence. He can never remember the names of the levels or their order, and he would rather pick from something he can see.

Since Claude Code 2.1.111 he can type the effort command with nothing after it:

```
/effort
```

Called without arguments, `/effort` opens an interactive slider. The arrow keys move between the effort levels, and Enter confirms the one he lands on. He does not have to recall a level's name beforehand. The same release added the `xhigh` level for Claude Opus 4.7, which sits between `high` and `max`, and made it available through `/effort`.